### An empty diff or missing previous content after a write (Python Agent SDK)

An empty diff after a file write in the Python Agent SDK does not prove that the file stayed the same. A brand-new file gives an empty list too, and so does a write for which Claude Code skipped the diff. That list is `structuredPatch` in the `Write` tool's output, and its hunks carry `oldStart`, `oldLines`, `newStart`, `newLines` and `lines`. Missing previous content is also ambiguous: either the file is new or the old text was too large to include, and both leave `originalFile` as `None`.

```python
def print_hunks(output):
    for hunk in output["structuredPatch"]:
        print(hunk["oldStart"], hunk["oldLines"], hunk["newStart"], hunk["newLines"])
        print("\n".join(hunk["lines"]))
```